A bioinformatician wants to go from a scanned slide to protein predictions he can load into his image-analysis pipeline, and he wants to know which steps he can handle from a conversation in Claude.

The Strand AI connector for Claude covers the whole sequence. He can upload a de-identified whole-slide image, then browse his samples and the markers that are available. Before committing, he can estimate the credits a job will need. He can then run an inference job with Strand AI's Lattice model, which predicts protein-marker channels from H&E slides, or cancel one if he changes his mind. Cell segmentation is available on request. Finished results download in either OME-Zarr or OME-TIFF format, so he can choose whichever his pipeline reads. All of this is for research use only; Strand AI excludes clinical and diagnostic procedures.